# Setup review: a Claude Code project for a payments service

A teammate drafted a plan for a project in Claude Code Projects (public beta), where Claude coordinates work through threads, most of them cloud sessions. The review raised three issues.

**Draft: "Add all nine repositories to Context in case a task needs one."**
Change this. The optional **Context** field in the **New project** dialog accepts GitHub repositories along with files, folders, and Google Drive folders for threads to read, each added with **+**. Add only the repositories most tasks need. Others can join later through **Project settings > Environment**.

**Draft: "Include the GitLab repository and a GitHub repository I can only read."**
Neither meets the requirements. A project that works on code needs that code on github.com, which rules out GitLab, Bitbucket, and GitHub Enterprise Server. For a github.com repository, the connected GitHub account needs push access, and the Claude GitHub App must be installed on it.

**Draft: "Threads will follow our hooks and use the tools on my laptop."**
They won't. A cloud thread starts with the project's repositories, files, instructions, and memory, plus each repository's `CLAUDE.md`. It does not get the servers in a repository's `.mcp.json`, nor the hooks, permission rules, and `env` in `.claude/settings.json`. Nothing from the Claude Code setup on a personal machine reaches it either. Any plan that depends on those hooks or permission rules applying to cloud threads needs to be reworked before the project is created.